"Delegation should keep the quality and cut the price," a developer of satellite-map tiling software writes in a design note, planning to put Claude Fable 5.2 in charge of cheaper helpers for a codebase-wide bug hunt. Only the second half held in Anthropic's defect-search benchmark on Claude Managed Agents.

With Claude Fable 5.2 as orchestrator (the agent that delegates, at `high` effort) and Claude Sonnet 5.5 as subagents, mean F1 was 0.833 at $165 USD per run. Claude Fable 5.2 working alone beat that at every effort level. Even at `low` it scored 0.866 for $357 USD. The pairing trailed solo `low` by 3.2 points, `medium` by 4.3, and `high` by 7.5, while costing 54%, 56%, and 71% less.

If finding the most defects matters, the developer should run Claude Fable 5.2 alone, one session per part. The pairing suits a cost ceiling. These November 2026 runs preceded the model's release.